# A conversation about an EFS customer with no status

Two engineers work at a platform that offers Enterprise Frontier Safeguards (EFS) on Claude Platform. Their customers apply to Anthropic directly.

**Tomás:** The Ruby dashboard shows `nil` for this customer's `programs.efs`. That's their EFS status. Were they turned down?

**Ingrid:** You can't tell from `nil`. An empty status doesn't say whether Anthropic declined the user profile. In general, it's empty when the organization isn't set up for programs or the customer isn't marked as eligible. For a marked profile, a decline normally reads `rejected`.

**Tomás:** So I should mark them. I tried, and got a 403. The request for the newest eligibility list version gave me a 404 too.

**Ingrid:** Both are expected for us. Our customers apply to Anthropic directly, so we don't get the list and we don't mark anyone. There's nothing to repair. If we were a platform that marks its own customers, that 403 would go to our Anthropic account team.

**Tomás:** Then why is the status empty?

**Ingrid:** A direct applicant has no mark, and their status can stay empty until Anthropic approves them.

**Tomás:** Is there anything I can check on our side?

**Ingrid:** One thing. Retrieve that individual user profile again without any beta whose name begins with `user-profiles-`. It's the only diagnostic step that applies to a direct applicant.

**Tomás:** And if it's still `nil`?

**Ingrid:** Ask the customer where their application stands.